The `spawn-runner` hook starts on-demand self-hosted runners for Claude Code. Once the egress rule for the self-hosted Agent Proxy (public beta) is applied, the hook should start a runner only while that rule is in place. On Kubernetes, it looks up the `claude-runner-egress` NetworkPolicy and exits with a retryable status when the policy is missing:

```bash
timeout 10 kubectl -n claude-runners get networkpolicy claude-runner-egress >/dev/null || { echo 'egress policy check failed or timed out' >&2; exit 1; }
```

For this lookup, the orchestrator's account needs `get` on `networkpolicies` in the runners' namespace.